**`go get` under Limited network access in Claude Code cloud sessions**

`go get` can fail inside a Claude Code cloud session when the session runs in an Anthropic-hosted environment whose network access level is **Limited**, the level that lets sessions reach package registries and other allowlisted domains. The failure affects Go modules that live on a less common host, for example `go.example.com/mylib`. Errors you might see include `unrecognized import path` and `The egress proxy does not look this Go module up`. The remedy is to have Go skip the Go module proxy for that host.